# Tool Reference: The Amass Connector

The Amass Connector is listed in the Claude marketplace as one cross-linked connector for publications, clinical trials, drugs, genes, regulatory approvals and patents. Amass's own phrase for it is "the biomedical intelligence layer for AI." Its data sits in six collections called "Cores," and it exposes 14 tools whose names mostly follow those Cores.

**Search tools (six, one per Core)**

```
search_amass_biomedcore_records
search_amass_drugcore_records
search_amass_genecore_records
search_amass_patentcore_records
search_amass_regulatorycore_records
search_amass_trialcore_records
```

**Record-retrieval tools (six, one per Core)**

```
get_amass_biomedcore_record
get_amass_drugcore_record
get_amass_genecore_record
get_amass_patentcore_record
get_amass_regulatorycore_record
get_amass_trialcore_record
```

**Remaining tools (two)**

```
get_amass_regulatorycore_document_section
send_feedback
```

The naming pattern is regular. Search tools start with `search_amass_` and end in the plural `_records`, while the per-Core retrieval tools start with `get_amass_` and end in the singular `_record`. Six search tools, six retrieval tools and the two others add up to 14.

RegulatoryCore is the only Core with a third tool named for it, `get_amass_regulatorycore_document_section`. The name echoes how the listing describes that Core: 7K+ FDA and EMA approvals, backed by 466K+ parsed document sections. Those sections come from labels, SmPCs, EPARs, review documents and regulatory history, so the Core has a count for approvals and a separate, much larger count for document sections.

The last tool, `send_feedback`, is the only one whose name refers to no Core and does not contain `amass`.